Using Microsoft Entra ID with Claude in Microsoft Foundry lengthens the install list in both Rust and Go. A Rust project runs its two base commands and then adds `anyhow`, `azure_core` and `azure_identity`:

```bash
cargo add anthropic --features foundry
cargo add tokio --features macros,rt-multi-thread
cargo add anyhow azure_core azure_identity
```

A Go project pairs Anthropic's Foundry package with the Azure Identity library, `azidentity`:

```bash
go get github.com/anthropics/anthropic-sdk-go/v2/foundry
go get github.com/Azure/azure-sdk-for-go/sdk/azidentity
```